**Reviewer's checklist for a Step 2 protocol foundation draft**

A draft from "Step 2: Clinical Protocol Foundation" (`references/02-protocol-foundation.md`), part of the clinical-trial-protocol Claude Code skill in Anthropic's anthropics/healthcare repository, can be compared against the subskill's own instructions. According to the skill's README, generated protocols do not substitute for professional biostatistician review, FDA Pre-Submission meetings or legal review.

- **Scope.** The draft should contain a formal title page and Sections 1-6, with compliance statements, a study summary, an introduction, objectives, design and population criteria.
- **Metadata table.** The title page should carry a markdown table with three rows: Official Protocol Title, NCT Number and Document Date. The date belongs in DD-MMM-YYYY format. The NCT number should appear as TBD, since it is assigned upon ClinicalTrials.gov registration.
- **Confidentiality.** A statement should declare the protocol confidential. The subskill's sample text calls the protocol and its related information the confidential and proprietary property of the sponsor, and the wording is meant to be adjusted for academic, NIH or industry sponsorship.
- **Regulatory identifiers.** A drug protocol should show an IND number and a device protocol an IDE number, matching the regulatory pathway for each. International trials should also show a EudraCT number. Anything undetermined should read [TBD].
- **Table of contents.** It should come after the title page and reproduce the template's Table of Contents structure verbatim, a requirement the subskill labels CRITICAL. The prescribed table of contents starts with the Statement of Compliance.